**Questions and answers: what a scientist receives from the instrument-data-to-allotrope skill**

The instrument-data-to-allotrope skill is in the bio-research plugin of Anthropic's knowledge-work-plugins repository. It converts instrument files to the Allotrope Simple Model (ASM) format, preferably with the allotropy library.

**Can a scientist pass parser code to a data engineer?**
Yes. The skill generates standalone Python scripts for handoff, with a command like this one:

```
python scripts/export_parser.py --input "data.csv" --vendor "VI_CELL_BLU" --output "parser_script.py"
```

**What does the skill claim about the exported script?**
It calls the script production-ready for data pipelines and says that it can run in Jupyter notebooks. The script is also described as including inline documentation and needing no external dependencies beyond pandas/allotropy.

**What does a file for LIMS upload look like?**
One illustrative example starts from ELISA data and ends with a flattened CSV, a 2D table with one row per measurement. Its columns are `sample_identifier`, `well_position`, `measurement_value`, `measurement_unit`, `instrument_serial_number`, `analysis_datetime` and `assay_type`. In that example the file is validated against common LIMS import requirements.

**What is the user told if native parsing fails?**
The skill instructs Claude to report that metadata completeness is reduced and to suggest exporting a different format from the instrument. Those are the last two of four steps. Before them, Claude is to log the error for debugging and fall back to the skill's flexible parser.